A developer runs a homework help site in PHP. Students send everything from "what is 7 times 8" to multi-step geometry proofs. She wrote a keyword filter that guesses which questions deserve careful reasoning from the model, and the filter keeps guessing wrong.

The Claude API can make that decision for her. Extended thinking lets Claude reason before it answers, and its adaptive mode has Claude decide dynamically when to think and how much. Adaptive thinking is the recommended mode for Claude 4.6 and later models: Fable and Mythos 5, 5.1 and 5.2, Opus 4.6 and later, and Sonnet 4.6 and later. With the Anthropic PHP SDK she can send every question the same way and retire the filter:

```php
$message = $client->messages->create(
    model: 'claude-opus-5-6',
    maxTokens: 16000,
    thinking: ['type' => 'adaptive'],
    messages: [['role' => 'user', 'content' => $question]],
);
```